A film festival's scheduling tool already keeps Claude's searches on a handful of cinema databases through the Messages API, with no special headers. The developer is now rebuilding it on Claude Managed Agents and is listing what his requests need beyond the site list.

One item is a beta header, an opt-in that gives access to a feature before it joins the standard API. Using web domain restrictions through Managed Agents, where they are in Beta, requires this value:

```
managed-agents-2026-04-01
```

His old tool worked without one because no beta header is listed as required for web domain restrictions in the Messages API, where the feature is Available.

With the header in place, he moves `allowed_domains` from the tool in the request to the `web_search` and `web_fetch` entries of the agent toolset. Each list there holds at most 64 ASCII domains, and `web_fetch` domains cannot include a path.